High, Medium and Low are the three confidence levels attached to research findings, standing for strong evidence, suggestive evidence and an early signal respectively. Confidence sits beside four other elements: a one-sentence statement of the insight, attributed evidence, a count of supporting participants or sources, and an account of impact. The target is 5-8 such findings, ranked by frequency x impact, in the output of synthesize-research, a skill in the product-management plugin of Anthropic's anthropics/knowledge-work-plugins repository.